The spend cap and the spend limit are two different customer-side controls in Linked billing (beta), the feature that charges Claude API usage to a customer's own Claude organization. The spend cap is monthly, optional, and set by the customer for one developer's app. The spend limit is also monthly but applies to the customer's whole organization. When either is reached, the Claude API refuses requests billed to that customer and doesn't charge the developer instead.